**Q: What's the math for turning a Zoom raw video pixel from YUV into RGB?**

The Zoom plugin's Linux Video SDK guide, in Anthropic's knowledge-work-plugins repository, uses the ITU-R BT.601 formula. Y is the pixel's brightness value, and U and V are its color values. First offset them: C = Y − 16, D = U − 128 and E = V − 128. Then compute red, green and blue with integer arithmetic and a right shift by 8, and clamp each result to the range 0–255.

```cpp
int C = Y - 16;
int D = U - 128;
int E = V - 128;

int R = (298 * C + 409 * E + 128) >> 8;
int G = (298 * C - 100 * D - 208 * E + 128) >> 8;
int B = (298 * C + 516 * D + 128) >> 8;

// Clamp to [0, 255]
R = std::max(0, std::min(255, R));
G = std::max(0, std::min(255, G));
B = std::max(0, std::min(255, B));
```